**Can my pre-warm mirror extended-thinking requests exactly?**

*Our service runs extended thinking on a Claude 4.6 model. I know a cache warm-up should use the same thinking settings as live traffic, so I planned to put `thinking.type: "enabled"` on the `max_tokens: 0` call.*

That request will fail. The Claude API answers `max_tokens: 0` combined with `thinking.type: "enabled"` with an `invalid_request_error`. A pre-warm, meaning a zero-output request that writes the prompt cache in advance, therefore has no way to match extended-thinking traffic.

The limit applies wherever that setting is accepted, which is Claude 4.6 and earlier models and Claude Mythos Preview. A pre-warm without the setting may or may not help; `cache_read_input_tokens` on the first real request tells you.